**Telling an agent who it is and how to work**

A Claude Code plugin agent is told its role, duties, steps, standards, output and handling of unusual cases in text that speaks to it directly as "you". Anthropic's agent-development skill in the plugin-dev toolkit calls for this second-person voice and starts the text with "You are [role] specializing in [domain]." Five parts follow in order: Your Core Responsibilities, Analysis Process, Quality Standards, Output Format and Edge Cases. Together they form the skill's standard template for the agent's system prompt.